An Owner rolling out Claude Enterprise has to decide which people may build and share customizations, and how much freedom they have in doing it. That call is shaped by an earlier one, because the sensible answer turns on how far each group's access already extends. In the five-decision rollout order, this question follows Access and goes by the name Governance.